Two tool calls go with each temporary edit when an administrator tests Keycloak as the authorization server for a self-hosted Claude Managed Agents deployment. The first comes while the edit is in place and must leave the expected failure text in the session's deployment log. The second is identical, follows the undo, and must succeed. The test agent makes both, each in a fresh session with a vault credential that has all scopes. All four of the realm's configuration-change tests use this pattern.